**Five setup mistakes with axt-verify, and their corrections**

`axt-verify` is Anthropic's verifier for the Access Transparency transparency log, a beta, append-only record of Access Transparency events on Claude Platform that is read through the Compliance API. The log publishes checkpoints, which are signed statements that commit to every entry so far.

1. **Looking for a flag that takes the key.** The tool does not read the Compliance Access Key from a flag or from a file. It reads the `ANTHROPIC_COMPLIANCE_ACCESS_KEY` environment variable.

2. **Copying the organization UUID out of an API response.** The `--org` value fixes the origin line that every checkpoint must carry, so it cannot come from the responses being verified. Open `platform.claude.com/settings/organization` in the Claude Console after switching to the organization, or use the parent's list of organizations.

3. **Covering all children with one job.** A parent-organization key does not widen a copy's scope. Each child organization needs its own copy, its own `--org` and its own `--state` file.

4. **Assuming that `run` audits all history.** It starts 7 days (by `created_at`) before the newest event that the previous run read. That overlap outlasts the Activity Feed's 2-business-day delivery time and catches late or out-of-order events, and `--overlap` adjusts it. To spot an older event removed from or rewritten on the feed, keep your exports and compare them with a fresh re-export.

5. **Reading only the exit status.** Events served without `transparency_log_leaf_index` are reported as Not logged and still allow exit status `0`. They are expected only from before the log was created or while the organization was not enrolled. Look through the list for any event dated after log creation inside an enrolled period.

A correct job, scheduled at least daily (hourly is reasonable):

```bash
export ANTHROPIC_COMPLIANCE_ACCESS_KEY="<your Compliance Access Key>"
axt-verify --org "$ORG_UUID" --state "/var/lib/axt-verify/$ORG_UUID.state" run
```